**Q: `allowedWorkspaceFolders` lists `work`, but Code sessions on our SSH host get no access to it. Why?**

The entry isn't a full path. Claude Desktop v3.6556.1 (2026-10-22) changed `allowedWorkspaceFolders` on SSH hosts in Code so that an entry is left out, and allows nothing, unless it is a full path for that host with no `..` in it.

- Write `~/work`, not `work`.
- On Windows, write `C:\work`, not `\work`.

Symbolic links have their own rule. A symbolic link listed inside another listed folder is left out too, so list the folder that it points to instead. In your case, changing `work` to a full path such as `~/work` meets the requirement.